**Resumption tokens handled by your own code**

A resumption token is the value that the Claude API can return when Resumable Messages (beta) pauses a long assistant turn. Applications that skip the SDK's automatic resuming pass these tokens along themselves. The first request enables Resumable Messages. After that, every paused response supplies a token, and the application sends it back in the next request, repeating until the turn ends. The feature needs the beta header `resumption-2026-10-08` and a supported model, such as `claude-opus-5-6` or `claude-sonnet-5-6`. A short response might not receive a token at all.